# Worked Example: Two Teams, Two Claude Code Marketplaces

A platform engineer maintains Claude Code plugins for a backend team and a mobile team. She wants each team to see only its own plugins, and one mobile plugin relies on the backend team's `code-formatter` plugin.

**Splitting the catalog.** Her first idea is one `marketplace.json` catalog with a per-entry setting for who sees what. Entries have no audience field, though, and anyone who adds a marketplace sees every plugin in it. She therefore hosts one marketplace per team and sends each team its own command:

```text
/plugin marketplace add your-org/backend-plugins
/plugin marketplace add your-org/mobile-plugins
```

**Granting access.** Both GitHub repositories are private. A git token has no place in `marketplace.json`, since no field holds one, and Claude Code's access to a git-hosted marketplace or plugin follows each user's git setup. She grants each developer access to the repositories they need. Had a plugin come from an `archive` source, a download from a URL, its entry could have set `headers` or `headersHelper` instead.

**Linking the plugins.** The split does not rule out the dependency. A marketplace entry may declare dependencies on other plugins, including ones that another marketplace publishes, so the mobile plugin's entry declares a dependency on `code-formatter` with a version range.

**Making the range resolvable.** Version ranges resolve against git tags in the form `<plugin>--v<version>`. She asks the backend author to tag every release that way, so version 2.0.0 gets the tag `code-formatter--v2.0.0`, and the mobile plugin has versions to resolve against.